**When no migration work is needed**

Some clients can adopt Claude Fable 5.2 or Claude Haiku 5.5 and never see reasoning invalidated by a history mismatch. What they share is that content once sent to the Claude API goes back unchanged: same top-level `system` prompt, same set of `tools`, same earlier messages, with no side effect modifying any of them. Such integrations never notice preserved thinking, the check those models apply to replayed `thinking` blocks. The exemption holds only if nothing changes indirectly either.